Sharing a Claude project with a group, in beta on Enterprise plans for classic projects, ties access to group membership. Members who join the group later get access automatically. Members who leave lose it, unless they have access another way. Deleting the group removes its access to any projects shared with it. Two delays apply: a newly visible group can take a few minutes to appear in the picker, and access changes can take up to five minutes to apply.